Design Systems is a revamped feature of the integrated Claude Design, Anthropic's product for building visuals with Claude, and it is managed in Settings > Design Systems. Each design system becomes an artifact that Claude can use in any conversation, including in Claude Code. To bring an existing design system over, a user moves it from the Artifacts page in Claude and chooses "Finish setting up." Claude then reorganizes the files so they can be previewed and edited. This can't be undone.